A video editing service has a chat assistant that starts renders lasting several minutes. Its developer keeps each conversation on the server so requests stay small, and notices that reporting a finished render often fails with a 404.

The server-side storage is a message thread, a Messages API beta (header `message-threads-2026-08-12` on every request) that lets later requests carry only new messages. A thread is short-lived: it expires 5 minutes after its last request. The render is an async tool call, one that keeps running while the conversation proceeds, and a call lasting minutes can outlive its thread. The request delivering the late result, the outcome sent after the call finishes, then gets a 404 error.

The fix is a replay. The application sends the full conversation from its own copy, including the result, in a new request with `"thread": {"type": "create"}`.